**Learning a project before recommending automations**

Before suggesting anything, Claude first collects facts about the project. It lists package.json, pyproject.toml, Cargo.toml, go.mod and pom.xml to identify the project type, then searches package.json for dependency names:

```bash
cat package.json 2>/dev/null | grep -E '"(react|vue|angular|next|express|fastapi|django|prisma|supabase|convex|stripe)"'
```

It checks whether `.claude/` or `CLAUDE.md` already exists and lists directories such as src/, app/, lib/, tests/, components/, pages/ and api/. These steps make up Phase 1, Codebase Analysis, of the `claude-automation-recommender` skill in the claude-code-setup plugin from anthropics/claude-plugins-official.